Priyanka is a backend developer who has just been moved onto a team that builds on the SAP Cloud Application Programming Model. She already works with an AI assistant on other code and wants to know whether anything exists to support AI-assisted work on this kind of project in particular.

The Claude marketplace lists a plugin for that purpose, named CDS MCP. Its description reads: "Model Context Protocol (MCP) server for AI-assisted development of CAP applications." CAP is the abbreviation for SAP Cloud Application Programming Model, so a CAP application is a project built on that model, which is what her team maintains. What the plugin provides is an MCP server, with MCP standing for Model Context Protocol. Priyanka can find it among the marketplace plugins at https://claude.com/marketplace/plugins/cds-mcp, where the listing also offers a "View source" link to the plugin's source.